A multiplication tool for Claude can be written in Ruby with no `input_schema` JSON typed anywhere. The developer states what the tool does in one sentence, points to a class listing its parameters, and writes a method that computes the result; the Claude API's Ruby SDK produces the JSON schema from that. The parent class that makes this work is `Anthropic::BaseTool`, used with the SDK's beta tool runner, which runs the tool whenever Claude requests it.

```ruby
class MultiplyInput < Anthropic::BaseModel
  required :a, Integer, doc: "First factor"
  required :b, Integer, doc: "Second factor"
end

class Multiply < Anthropic::BaseTool
  doc "Multiply two numbers"
  input_schema MultiplyInput

  def call(input)
    (input.a * input.b).to_s
  end
end
```